The previous maintainer of a podcast show-notes tool left behind a config file holding one unexplained ID and a spreadsheet of sandbox setups that nobody trusts. The new developer needs to see which setups really exist and what that ID points to.

In Claude Managed Agents (beta), a sandbox setup is an environment: it is created once and referenced by ID whenever a session, one run of the agent, starts. The Python SDK has a call for each of her questions:

```python
# Every environment
environments = client.beta.environments.list()

# One environment, by its ID
env = client.beta.environments.retrieve(environment.id)
```

`list()` replaces the spreadsheet, and `retrieve()` fetches the single environment whose ID it is given, here the string from the config file. Unique, descriptive `name` values make listed environments easy to tell apart, so she should choose them for any environment she creates later.